**Where does Anthropic's financial services repo spell out how an earnings update should be done, step by step?**

The instructions are in a reference file named workflow.md, titled "Detailed Workflow for Earnings Updates." It belongs to the earnings-analysis skill, which is part of the earnings-reviewer agent plugin in Anthropic's GitHub repository anthropics/financial-services. The full path is:

`plugins/agent-plugins/earnings-reviewer/skills/earnings-analysis/references/workflow.md`

The file gives detailed step-by-step instructions for each phase of the earnings update process. It opens with a warning to use only the latest earnings data, and its first phase covers earnings data collection. The repository's README says that its agents draft analyst work product for review by a qualified professional and that nothing in the repository is investment advice.